An entry of `model_breakdown`, the per-model array in a Claude Code Usage Report record, has three members. `model` is the name of the AI model used, `estimated_cost` gives an `amount` in minor currency units together with a `currency` code, and `tokens` holds four token counts. The beta Claude API endpoint `GET /v1/organizations/usage_report/claude_code` returns entries like this one:

```json
{
  "estimated_cost": {
    "amount": 186,
    "currency": "USD"
  },
  "model": "claude-opus-5-5",
  "tokens": {
    "cache_creation": 2340,
    "cache_read": 8790,
    "input": 45230,
    "output": 12450
  }
}
```